**Standing approval extends to dependencies**

Standing approval is what the user gives by allowlisting the eval runner command for a `/claude-api hillclimb` session. It reaches everything that command executes, which includes the packages the runner depends on. Pinning those dependencies keeps the executed code fixed while the loop evaluates a Claude-powered app, and the means are a lockfile plus this install command:

```bash
npm ci
```

The scaffold's harness-integrity gate, a hash check on harness files, includes a lockfile beside the runner or in the directory it is run from, but it does not cover `node_modules/`.